**Which two values must not end up in `agent_identity.direct.audiences` when we go back a release, and what's the threat?**

For self-hosted Claude Managed Agents with workload authorization grants (beta), the values are the issuer URL and the token endpoint of each authorization server. Neither may appear in the old release's `agent_identity.direct.audiences`.

A grant is the short-lived JWT that your server signs for an agent and trades at an authorization server for an OAuth access token. If either value is listed in that setting, an MCP server could offer an agent token at that authorization server as a grant. Go through your authorization servers one by one and look for both values in the old release's setting. This rule applies to every rollback, whether or not the target release has grants.